**Q:** Once an article is performing well, I assume it's best to leave it untouched and move on. Is that what Anthropic's marketing plugin advises?

**A:** The advice runs the other way. The `content-creation` skill in the marketing plugin of Anthropic's knowledge-work-plugins repository says to update and refresh high-performing content regularly. That point belongs to its guidance on integrating content with SEO (search engine optimization), which includes other recommendations as well. One is to aim for comprehensive coverage of the topic, on the skill's reasoning that search engines reward depth. Another is to answer related questions, and the skill suggests checking "People Also Ask" for ideas about which questions to cover.